The Claude agent behind a bike-share operator's rebalancing planner has to talk to exactly one outside host, the operator's station feed. The Rust developer wants to name that host up front instead of asking the agent in its prompt to stay away from everything else.

Claude Managed Agents (beta) handles this with limited networking, a setting on the environment that lists the hosts the agent needs. In the Rust SDK (the `anthropic` crate), the setting is built with `BetaLimitedNetworkParams::new()`, the hosts go in `.allowed_hosts([...])`, and the result is passed to `BetaCloudConfigParams::new().networking(...)`:

```rust
use anthropic::types::beta::environments::{
    BetaCloudConfigParams, BetaLimitedNetworkParams, EnvironmentCreateParams,
};

let network = BetaLimitedNetworkParams::new().allowed_hosts(["stations.example.com"]);
let params = EnvironmentCreateParams::new("rebalancing-env")
    .config(BetaCloudConfigParams::new().networking(network));
let environment_id = client.beta().environments().create(params).await?.id;
```

The host name above is a placeholder for the real feed. The environment is created during setup, and its ID is stored for sessions to use.